**`"type": "sdk"` MCP servers**

`"type": "sdk"` marks an in-process Model Context Protocol (MCP) server. Registering one is reserved for an SDK host application, such as an Agent SDK application or the desktop app. When Claude Code finds such an entry in `.mcp.json`, `~/.claude.json`, or settings, it skips the entry and reports:

```
Skipped — MCP server "<name>" declares type "sdk", which only an SDK host application can register
```